A podcast hosting service keeps a file naming the repositories Claude may use from Slack, and a pipeline pushes that file regularly. Last month the player team renamed one repository, and another team then created a new repository under the old name. The file still has the old name.

Pushing the file unchanged is risky. With a Claude Tag Bundle, which gives Claude access to GitHub repositories wherever it is attached in Slack, a renamed repository's former name can grant access to another repository that took the name.

Anyone who stores a list should update its names from a fresh read before sending it through the Claude Tag API (beta, Claude Enterprise organizations only). In the Python SDK, the read is:

```python
client = anthropic.Anthropic()

result = client.beta.organization.claude_tag.bundles.repositories.retrieve(
    "capp_011CZkZjLP1cWxj5EtMmdgbq"
)
```

The pipeline corrects the stored names against this result and then sends its update.